**How a batched request can turn out, in Rust**

A request in the Claude Message Batches API can succeed, fail with an error, be canceled or expire. Rust code separates these by matching on a result line's `result`. Success provides `result.message`, an error provides `result.error`, and `.kind()` tells a canceled request from an expired one. The Claude API Rust SDK models these outcomes as the enum `MessageBatchResult`.

```rust
match line.result {
    MessageBatchResult::Succeeded(result) => { /* use result.message */ }
    MessageBatchResult::Errored(result) => { /* use result.error */ }
    other => eprintln!("{}", other.kind()),
}
```